**Q: For Zoom data exports, I believe a single scope covers both listing the downloadable files and getting a download link. Is that so?**

That's right. The Zoom plugin in Anthropic's knowledge-work-plugins repository has a granular OAuth scopes reference that maps Zoom API endpoints to scopes, and it lists `data_request:read:download:admin` against two Data Requests endpoints. One is Get download link for data access request file, and the other is List downloadable files for export data request. The scope appears only with the `:admin` suffix. It is not the scope listed for the remaining read endpoint in that table, List data request history, which uses `data_request:read:history:admin` instead.